`thinking_delta` events, which stream the text of Claude's thinking blocks in the Claude API, don't come in uniform sizes. Large chunks can appear between smaller ones, because the stream processes content in batches. An event can also be empty inside a block that carries text in other events, so an empty `thinking_delta` doesn't show that the block itself is empty.